A prototype for planning theater lighting cues was built on the Messages API, where a second model gives guidance through the advisor server tool (`advisor_20260301`). The team is moving to Claude Managed Agents (beta) and wonders whether its logs will still show that guidance.

The answer carries over, because readability is the advisor model's policy. A model that returns plaintext results with the Messages advisor tool delivers readable text content in a session. A model that returns redacted results there delivers `[{"type": "redacted"}]` here, while the agent reads the full advice server-side. Advisor thinking is never surfaced in either case.

For example, `claude-opus-5-6` is redacted. `claude-opus-4-8` is plaintext, but it is valid only when the agent's own model is `claude-opus-4-8` or below. The delivery channel does change: advice arrives through thread events rather than `advisor_tool_result` blocks.